**How do I test whether my use case actually calls for a self-hosted sandbox in Claude Managed Agents?**

Check it against three needs. A self-hosted sandbox, where a worker program on your infrastructure runs the agent's tool calls, fits when the agent has to work on data that can't leave your network, reach internal services that aren't publicly routable, or run under your organization's own compliance and audit controls on hosts that you configure, log, and audit. Keep one limit in mind for all three: whatever a tool returns to the model still reaches the Managed Agents service, which Anthropic operates. If none of these needs applies, the default cloud environment is the choice. The feature is in beta.